A founder whose startup runs on a language model it trained itself is asking whether it is a retreat to switch to an outside model. Tabnine, an AI coding assistant, went through that change. According to Anthropic's case study, Tabnine prioritizes privacy, security and personalization, and it initially used a proprietary in-house LLM (large language model). That arrangement was a temporary measure. To improve the developer experience, Tabnine searched for a more sophisticated LLM, and the search led it to Claude. The founder can read this as one company's path: the homegrown model came first, and the move away from it was driven by the goal of giving developers a better experience.